Months after a colleague set up daily consolidation of fees, a finance manager wants to see which summary entries it has actually generated. In TRES Finance that setup is a rollup rule, and the tres-rollup-rules skill in the TRES Finance plugin for Claude Code explains how to inspect its output. The query asks for sub-transactions of the two rollup types and passes the rule's id as `typeId`:

```graphql
subTransaction(type_In: ["rollup", "rollup_fee"], typeId: "<rule_id>") { totalCount }
```

Both parts are needed. According to the skill, `typeId` only means the rollup rule id when it is paired with a rollup `type`, so the manager cannot rely on `typeId` alone to identify the rule. The type values are lowercase, as with other sub-transaction type filters on this query.